**Help desk reply: one model, several clouds, which Claude Mythos 5.1 ID?**

*Ticket:* "Our service calls Claude Mythos 5.1 on the Claude API. We are adding Amazon Bedrock and Microsoft Foundry deployments. Can we reuse the model string?"

*Reply:*

You can reuse it on Microsoft Foundry, but Amazon Bedrock needs a different one.

The model ID is the string that names the model in a request. On the Claude API you are sending `claude-mythos-5-1`. Three other platforms accept that exact unprefixed form:

- Microsoft Foundry
- Claude Models on Google Cloud (Google managed)
- Claude Models on Google Cloud (Anthropic managed)

Amazon Bedrock adds a prefix, and the prefix depends on which of its two variants you use:

- Amazon Bedrock: `anthropic.claude-mythos-5-1`
- Amazon Bedrock (bedrock-runtime): `global.anthropic.claude-mythos-5-1`

Find out which variant your new deployment targets before you set the value.

You also mentioned that a partner company wants to run the same integration. Copying the ID is not enough for them. Claude Mythos 5.1 is restricted to organizations that Anthropic has verified through its verification programs, for example the Cyber Verification Program. The partner would request access by applying to whichever program covers its use case.

Since you are building new deployments, consider the version as well. Claude Mythos 5.1 dates from September 1, 2026 and still has the status Active (verification required). It will stay unretired until at least September 1, 2027. Claude Mythos 5.2 has since become the current Mythos model, and a migration guide explains the move from 5.1 to 5.2.